A skincare founder is having Claude build an ad too long for one clip, so it is split into several segments. She wonders why Claude renders the first piece and then waits instead of producing everything at once.

Rule 9 of the QuickDesign CLI skill requires that pause. Multi-segment plans stop after segment 1 for visual approval, and segments 2..N are rendered only once the user confirms that segment 1 came out right. The reason is voice continuity: the audio extracted from segment 1 is passed to every later segment through the `--reference-audio` flag so the same voice carries through the ad. Whatever is wrong in segment 1 travels with it. A wrong voice, a wrong avatar identity, a mispronounced word or off-brand framing would be inherited by every segment rendered afterward.